While debugging a Ruby job that writes sports match recaps with Claude, a developer sees one server error repeated automatically and another one not repeated. The pauses between attempts also vary in length. She expected the status code alone to settle the matter.

In the Anthropic Ruby SDK, response headers can account for both observations. When a response from the Claude API carries an `x-should-retry` header, whose value is `true` or `false`, the SDK follows that header instead of the status code in deciding whether to retry. A 5xx error is normally retried, but with `x-should-retry` set to `false` the header wins. For the wait between attempts, the SDK pauses for as long as the `retry-after` header says, or it uses a short exponential backoff, meaning delays that grow from one attempt to the next.